A marketing designer can't find the slide decks she built in Claude Desktop before her agency moved to the Enterprise Admin Console. A colleague is missing an optional plugin from the agency's marketplace. Both computers migrated on old releases.

Two later releases fill these gaps. Claude Desktop 7.37095.0 brought designs and slide decks to devices that had migrated earlier; until then, they stay on the device but aren't listed, so her decks aren't lost. Claude Desktop 2.42304.0 brought optional organization plugins from a marketplace at the same repository or URL as before.

A device that migrated before one of these releases gets the items the first time it starts that release or a later one, provided the **Automatically import earlier third-party sessions** switch is on. The administrator finds it under **Claude.ai data import** on the console's **Capabilities** page.